**DMCA Takedown**

DMCA Takedown is an agent in the `ip-legal` plugin of Anthropic's Claude for Legal repository; DMCA refers to the Digital Millennium Copyright Act. The agent handles three jobs: it drafts a takedown, triages a takedown that was received, or drafts a §512(g) counter-notice. All three run from a single command:

```
/ip-legal:takedown
```

Each result is a draft for attorney review.